**When I hit Publish on my plugin in the Anthropic directory portal, does it go live right then or does a human approve it? And do I repeat this for every release?**

Look at the **Auto-publish** row on the plugin's **Overview** tab, which names the publish setting Anthropic has applied. The settings include:

* **The reviewer publishes only the first version**: you select **Publish** for the first version, and a reviewer then publishes it.
* **You publish the first version**: selecting **Publish** puts the first version live.

With either setting, you generally don't repeat the step. Later versions that pass the checks go live on their own, with two exceptions: you've turned auto-publish off, or the plugin is waiting for a reviewer.